**Prefix check invalidation has two boundaries**

Invalidation by the prefix check, the Claude API's comparison of the content ahead of each returned thinking block on models with preserved thinking, is limited on both sides. It begins at the change: thinking located before the changed content remains valid. It ends at the last block that existed when the change was made: thinking that Claude produces afterward is valid too. Only blocks that already followed the change become invalid.